Four Claude Code tasks run the same test script side by side on Marco's machine, and each one writes its output to `/tmp/results.txt`. They overwrite one another, so he has been passing a hand-picked file name into every prompt.

The `CLAUDE_JOB_DIR` environment variable removes that chore. Every Claude Code background session, such as one dispatched from agent view (a research preview feature), has the variable set to its own `~/.claude/jobs/<id>` directory. Shell commands that the session runs can write temporary files to `$CLAUDE_JOB_DIR/tmp` without colliding with parallel sessions.

Marco has each session run his script like this:

```bash
./run-tests.sh > "$CLAUDE_JOB_DIR/tmp/results.txt"
```

The command is identical in all four sessions, yet it resolves to a different path in each. The `tmp` directory is removed when its session is deleted, so it suits temporary output only.